**Q: My MCP server (TypeScript SDK v2, over HTTP) passed all my hand testing and the self-check script, but overlapping calls come back with `-32603` "Internal server error". What could cause that?**

Check what your `createServer()` factory, the function that builds the `McpServer`, returns. It must return a new `McpServer` on every call. According to the v2 guide in Anthropic's mcp-builder skill, a factory that returns one shared instance passes manual tests and the self-check script because they send one request at a time. When a request arrives while another is being served, it fails with `-32603` "Internal server error". The underlying cause goes only to the handler's `onerror` option. The fix is to construct the `McpServer` and register everything inside the factory.